"Data access the person allowed" is the heading under which Anthropic's Clinical Trial Forecast skill quotes the permitted outside tools in a sub-agent's brief. These can be a registry or literature connector belonging to the person's organization, or the task's web search and web fetch, and they appear only where the person said their organization permits them for this work. The skill instructs sub-agents to use exactly those tools and no other, even when more tools are available to them.